Table data, Python callbacks, parameter execute and CHOP execute all fall under DAT operations in the TouchDesigner plugin listed in the Claude plugin marketplace. Whenever a DAT, one kind of TouchDesigner element, is being created or populated, a specific skill from that plugin is meant to be used, whichever DAT it is. The skill for this work is `td-dat-family`.